Someone looking for the official Airtable MCP server for use with Claude can find it packaged inside a plugin. In the Claude plugin marketplace, that server is bundled with a plugin whose stated purpose is to let Claude create bases and schema, work with records, and share UI for collaboration. The plugin that carries it is listed under the name Airtable.